# Readiness checklist: before a platform onboards its first Enterprise Frontier Safeguards customer

On Claude Platform, onboarding a customer to Enterprise Frontier Safeguards (EFS) is a request that Anthropic approve that customer's user profile for EFS. The approval matters for live traffic: while it is missing, Anthropic can refuse the customer's requests in a workspace with EFS on. Work through this checklist before starting.

**Confirm which flow applies.** The standard flow opens with three steps: check eligibility, create and mark the user profile, and wait for Anthropic's approval. If Anthropic told you that your customers apply directly, the flow for a customer who applies to Anthropic replaces those three steps, and you need neither the eligibility list nor the matching script.

**For the standard flow, have four things ready:**

- [ ] **Setup.** Your organization is set up to offer EFS.
- [ ] **Eligibility list.** You hold the newest version of Anthropic's eligibility list.
- [ ] **Matching script.** Your Anthropic account team has given you the script and its instructions.
- [ ] **Credential.** You have a credential for onboarding calls with the Developer role or higher, and it comes from the organization that carries your customers' traffic.

**If the list is out of reach,** check two conditions. Access opens once you are approved and have accepted the EFS terms, and both are required.

**When you fetch the list,** download each version one time and record that version's ID. The requests are the ones used for zero data retention (ZDR), so a team that already fetches the list for ZDR knows them.